**`drop_block_probe.py` commands ordered by cost**

`drop_block_probe.py` replays captured Claude API requests to test preserved thinking on models such as Claude Opus 5.5 and Claude Fable 5.1.

```text
python3 shared/preserved-thinking-migration/drop_block_probe.py captures/ --dry-run
python3 shared/preserved-thinking-migration/drop_block_probe.py captures/ --yes --count-tokens --mode error
python3 shared/preserved-thinking-migration/drop_block_probe.py captures/ --yes --json probe.json
python3 shared/preserved-thinking-migration/drop_block_probe.py captures/ --yes --mode error
```

The first line validates the capture, prints the plan and sends nothing. The second uses the free token-counting endpoint, where 400s mark breaks. The last two are billed: a `drop_block` replay with one conversation per file, and a replay with `prefix_mismatch_behavior` "error" that yields the 400 text.